**Inspecting RBAC roles and their permissions**

To learn which permissions an RBAC (role-based access control) role has, send GET /v1/organizations/rbac_roles/{rbac_role_id}/permissions, which gives `SyncPageCursor[RBACRolePermission]`. Dropping `/permissions` fetches the `RBACRole` itself, and GET /v1/organizations/rbac_roles lists roles as `SyncPageCursor[RBACRole]`. All three requests are reads, and they are everything the Anthropic Python SDK exposes for roles: `permissions.list(rbac_role_id, **params)`, `retrieve(rbac_role_id)` and `list(**params)` on `client.organization.rbac_roles`.

```python
permissions = client.organization.rbac_roles.permissions.list(
    rbac_role_id, **params
)
```